**Our IT team approves each Claude Code release before developers use it. How do we block builds newer than the approved one?**

Use `requiredMaximumVersion` in managed settings, the configuration your organization deploys. It names the newest Claude Code version that is allowed to start. This example blocks startup on anything above 2.1.345:

```json managed-settings.json
{
  "requiredMaximumVersion": "2.1.345"
}
```

If a developer launches a version newer than that ceiling, Claude Code exits at startup with a message telling them to install an approved version through your organization's approved method. The key needs Claude Code v2.1.163 or later. It has to be in managed settings, since Claude Code ignores it anywhere else and gives no warning.